A new hire on a travel itinerary app learns poorly from long reading and asks for something hands-on with plenty of worked cases before touching the production prompts for Claude.

Anthropic's GitHub prompting tutorial suits this kind of learner. It is an interactive, example-filled tutorial on prompt engineering fundamentals, found in this repository:

```
https://github.com/anthropics/prompt-eng-interactive-tutorial
```

One condition matters when carrying its lessons into the app: the tutorial was written for Claude 3 models. Wherever it disagrees with the Claude docs page "Prompting best practices," the docs page is the one to follow. That page is the living reference and has tuning guidance for Claude's latest models.

The new hire can work through the tutorial for the fundamentals, then check each idea against "Prompting best practices" before editing the itinerary prompts.